**One local storage database per browser profile on Windows**

On Windows, all addresses in a browser profile share one local storage database, whereas macOS keeps local storage per address. That is the main way the two platforms differ in storing Claude for M365 data. The shared Local Storage folder sits beside an IndexedDB folder that carries the add-in address in its name. Both live in a folder belonging to one signed-in Office account, and the webview2 folder holds one such folder per account.